An integration test for a restaurant menu-costing agent keeps failing. It asks a running job to end, asserts on the next line that the job has ended, and finds the state `stopping`.

The test expects too much of the default behavior. In a self-hosted Claude Managed Agents environment (beta, header `managed-agents-2026-04-01`), `POST /v1/environments/{environment_id}/work/{work_id}/stop` is a request to the worker, and it plays out in steps:

1. The work item moves to `stopping`.
2. The worker detects this on its next lease heartbeat, the keep-alive signal that it sends for claimed work.
3. The worker cancels the session's in-flight tool calls and confirms the shutdown.
4. The work item becomes `stopped`.

The assertion should accept `stopping` right after the call. A Python SDK worker can take longer: it can't cancel synchronous custom tools (`@beta_tool`) and first waits up to 150 seconds in total for them.